**Several of our Managed Agents schedules fire at the same minute. What key ties an outcome webhook back to the right run, and where are the details?**

The key is `data.deployment_run_id`. It has the same value on a run's `deployment_run.started` event and on its `deployment_run.succeeded` or `deployment_run.failed` event. Arrival order is no help, since webhook deliveries are not ordered.

Payloads carry only the event type and resource IDs, so fetch the deployment run for anything more. After a success it holds `session_id`. After a failure it holds `error.type` and `error.message`.

In this Python sketch, `event` is the result of `client.beta.webhooks.unwrap()`, and `record` is your own function:

```python
data = event.data
match data.type:
    case "deployment_run.started" | "deployment_run.succeeded" | "deployment_run.failed":
        record(data.deployment_run_id, data.type)
```